**Confirmation gates in the QuickDesign skill**

QuickDesign is a plugin in the anthropics/claude-plugins-community repository whose skill lets Claude drive paid image and video generation. The skill's file `confirmation-rules.md` makes two pause points mandatory in any paid generation pipeline, and it says that skipping either one burns user credit and trust.

Gate 1 comes before any generation. Once Claude has resolved the inputs (uploads, prompt and model selection), it writes a plan summary. The summary states the type of job, the model, the references, the style, the script length and its segments, the voice continuity and the estimated cost in credits. It closes by asking whether to proceed or to adjust duration, resolution, audio or aspect. Claude then waits for "yes / proceed / go" or a tweak, and silence does not count as consent. The skill's reasoning is that generation costs tokens and time, and that settings are hard to change once a job is running. Even when the brief is complete, the pass catches the generic settings that users most often want to override: duration, resolution, audio on/off and aspect ratio.

Gate 2 applies when a banana edit, meaning an image edit made with Nano Banana, feeds into Seedance reference-to-video (R2V). Claude generates the edit, stops, shows it with a short caption, waits for an explicit response and only then runs Seedance. Two exceptions exist: the user has just seen a generated reference in the same turn and said "yapalım" or "go", or the user has explicitly said in the session "auto-proceed without showing me references".

Cost explains the second gate. By the skill's figures, an edit takes 30-60 seconds and about 12-48 credits, while Seedance R2V takes 3-5 minutes and about 400-600 credits. It puts the cost of a wrong edit that reaches Seedance at 50× more.